# Design Note: The Data-Generation Prompts in the Synthetic Test Data Notebook

**Scope.** This note covers the prompts that the Claude Cookbook notebook on synthetic test data (August 16, 2024, Python, model `claude-sonnet-5-5` on the Claude API) uses to ask Claude for values that fill a user's prompt template. Variables are that template's `{{double-brace}}` placeholders.

**Two templates.** One data-generation prompt assumes the user has already supplied example values for the variables. The other makes no such assumption.

**Shared structure.** Each version opens by giving Claude context about the situation. Each then directs Claude to reason carefully about the specs of every variable on its own and about the user's template as a whole, and only afterward to output test cases.

**Showing the output format.** The helper `construct_variables_block(prompt_template)` emits one XML tag for each variable with a placeholder inside. For a variable named `animal` it produces:

```
<animal>
[a full, complete, value for the variable "animal". (You do not need to repeat the variable name inside the tags.)]
</animal>
```

**Formatting example values.** The helper `construct_example_block(variable_dict)` converts a {variable: value} dictionary into XML. The input `{'animal': 'cat', 'topic': 'movement patterns'}` becomes an `<example>` element wrapping `<variables>`, which holds `cat` in `<animal>` tags and `movement patterns` in `<topic>` tags, with each tag and each value on its own line.

**Why realism matters.** According to the notebook, giving Claude examples may be the best way to improve its performance, and producing realistic inputs is half the battle in assembling ideal input/output pairs for multishot examples.